Targeted selection, also called judgmental selection, is one of the sampling approaches in the `audit-support` skill of Anthropic's finance plugin. It picks items by their risk characteristics. The skill gives it two roles: a supplement to random selection for risk-based testing, and the primary method when the population is small or highly varied. It focuses on the highest-risk items and uses testing effort efficiently, but it is not statistically representative and may over-represent certain risks.